The enrich-lead skill belongs to the partner-built Apollo plugin for Claude Code and Cowork. Its definition is stored at `partner-built/apollo/skills/enrich-lead/SKILL.md` in the GitHub repository anthropics/knowledge-work-plugins. The skill describes its job as "Instant lead enrichment": the user supplies a name, a company, a LinkedIn URL or an email, and the skill returns a full contact card. That card covers email, phone, title, company intel and next actions.